After three unanswered emails to a restaurant group, a freelance food photographer wonders whether a last message is worth writing or whether she should quietly drop it.

According to the outreach-composer skill in Anthropic's Small Business plugin, the last message is worth sending. The fourth and final message of its cold outreach sequence, the series for prospects with no prior connection, is a clean close-out sent on day +21 with a ceiling of 40 words. It says the sender will stop and leaves the door open, along the lines of "I'll leave it here, reach out anytime."

The skill says this close-out gets more replies than any of the middle touches, and its explanation is that the message removes the pressure. The photographer should therefore write a brief note announcing that she is stopping and inviting the group to contact her whenever it suits them.